During a recorded conference talk, a startup founder shows his terminal on stage, and a working key for Claude is readable on screen. The video is now online, and he wants that key never to work again.

Revoke API Key is the Claude API endpoint that does this:

```
POST /v1/organizations/api_keys/{api_key_id}/revoke
```

It turns an API key off for good, and this can't be undone. The permanence is the difference from Disable API Key, `POST /v1/organizations/api_keys/{api_key_id}/disable`, which turns a key off only until it is enabled again through the matching `/enable` endpoint. A disabled key can be turned back on; a revoked key cannot.

Since he has no intention of reusing the exposed key, revoking matches his goal. Because the step is irreversible, he double-checks the ID he puts in `{api_key_id}` before sending the request.